Where do the arguments for your function come from when Claude requests a tool? A `get_weather` tool that requires a `city` gets a value such as `{ "city": "San Francisco" }`, found under `input` in one of the response's content blocks. Beside it are the tool's `name` and the call's `id`. The Claude Messages API identifies this block by `"type": "tool_use"`.

```json
{
  "type": "tool_use",
  "id": "toolu_01T1x1fJ34qAmk2tNTrN7Up6",
  "name": "get_weather",
  "input": { "city": "San Francisco" }
}
```